Back from two weeks of leave, Priya, a university lecturer, faces three tasks before noon. She is sure she sent a colleague the revised exam schedule but cannot find the message. Several departmental email chains grew while she was away. And she has a curriculum meeting at eleven.

Her morning matches the three uses that the Claude marketplace listing for the Gmail connector names: "finding that message you remember sending, catching up on email chains you missed, or preparing for meetings." The connector links Gmail to Claude, which can then search her messages and read whole threads. Priya can ask Claude to locate the exam schedule she sent, to read the chains she missed and tell her what happened, and to pull together the email context she needs for the curriculum meeting.